**Q: My agent has about forty domains in a web tool's list and Claude Managed Agents rejects the update with a 400. Do I have to bisect the list to find the bad one?**

No need, because the `invalid_request_error` message tells you where to look. It names the list and the zero-based index of the offending entry:

```
allowed_domains.0: IP addresses are not supported...
```

The part before the dot is the list, here `allowed_domains` on a `web_search` or `web_fetch` entry of `agent_toolset_20260401`. The number is the position counted from zero, so `0` means the first entry, and the text after the colon gives the reason. In this example the first entry is an IP address, which is rejected in any form. Replace it with a plain hostname such as `example.com` and resend the request.